**Q: `claude auth logout` only drops my organization login, right? My other logins stay?**

It removes more than that. Running `claude auth logout` in your terminal does all of the following:

* signs you out of every Claude Code account, not only the organization
* removes your saved MCP server logins
* removes your plugin secrets
* deletes the stored copy of your organization's Enterprise Admin Console settings

If your organization sign-in has simply ended and you want to keep working, signing out isn't the only way forward. Running `claude auth login` lets you select the organization again, or your own account if the computer's managed settings allow it. After a logout, the console settings no longer apply to Claude Code on that computer.